An IT administrator at an architecture firm wants to replace the secret behind the connection between Claude and the firm's project-tracking servers. Rerunning her usual upgrade command does not do it.

The firm uses MCP Tunnels (private beta) on Kubernetes, and the secret is the tunnel token. An ordinary `helm upgrade` skips the chart's setup Job unless `api.token` is passed. To rotate the tunnel token, she increments `tunnel.tokenVersion` in her values file, generates a fresh Tunnels API token at claude.ai → Organization Settings → Connectors → Tunnels API, and passes that token to the upgrade:

```shell
read -rs API_TOKEN && export API_TOKEN

helm upgrade mcp-tunnel \
  oci://us-docker.pkg.dev/anthropic-public-registry/charts/mcp-tunnel \
  --version 0.1.0 \
  -n mcp-tunnel \
  -f values.yaml \
  --set api.token="$API_TOKEN"
```

Once the upgrade completes, she revokes the API token.